`grade`, the scoring output that an eval runner emits for the claude-api skill's report, must be a dict of the form `{metric_id: number}`, mapping each metric id to a numeric score. The full report viewer uses it to fill the declared metric columns of its Eval table. With any other form, those columns display dashes. Clicking into one passing case and one failing case shows whether every column has a number.